An administrator wants to cut down what the Office assistant reports from her staff's computers and hopes one switch will silence everything.

For users with a Claude account sign-in, the control is the organization's Claude setting that turns off third-party analytics. Claude for M365 then stops sending error reports and most usage events. It applies the setting only after loading the organization's settings, so earlier events, such as those during sign-in, can still be sent.

Several things continue: a small set of usage events with no conversation content, file contents, or file names; Sentry session records sent before the settings load; feature-flag requests and the feature variants sent directly to Anthropic; identifiers on model requests; and traces, logs, and metrics sent to Anthropic, other than crash log records. The setting does not apply to members managed from the Enterprise Admin Console.